After a week of staging runs, a release manager wants the access his agent kept requesting to become its default. In the openshell-policy quickstart of anthropics/claude-quickstarts, he runs this for the agent's profile, its set of policy files:

```sh
agentpolicy promote --profile <name>
```

It prints the grants that sessions were given and then used, as a diff of `policy.yaml`, proved inside the ceiling (the signed maximum network access for that kind of agent). He should read the diff. It changes what every later session of that kind of agent starts with, on the word of the sessions that asked for the access.

Adding `--apply` writes the change, but it works the plan out again first rather than reusing what was printed. For that reason he reads `git diff` before he commits.